**Walkthrough: finding where the money went in a multiagent Claude Managed Agents session**

Suppose a research agent that delegates work across several threads ran up a larger cost than expected. The Console session viewer can narrow down the cause without any scripting.

The session list is the first stop, because each row shows tokens in and out and cost next to the ID, name, status and agent. Filtering by status or created trims the list, and searching by ID goes straight to a known session. Once the expensive session is open, the timeline minimap shows a separate lane per thread.

Pressing `d` toggles the Inspector side panel. Of its five tabs (Session, Events, Tools, Resources, Threads), four are useful here.

- **Session** holds the details and metadata, along with a chart of cumulative cost plotted against the budget. A budget's amount is expressed in cents, so "500" means $5.
- **Threads** breaks the session down by thread, giving status, context size and cost for each. It charts context size for the current thread and lets you switch to another one, which is how you compare a costly thread with the rest.
- **Tools** lists every configured tool with its call count, failures and median duration. If one tool has many calls and many failures, jump from here to any individual call.
- **Events** presents the raw events in server order, each with its JSON. Its Deltas view covers messages that streamed while the page was open, so it does not help with messages that streamed before you arrived.